Allowing only the parent organization ID on a company network is not enough for Claude, since that ID doesn't extend to child organizations. Leaving it off is also a problem: parent owners and admins on that network then can't manage the console at admin.claude.com. With centralized management (Enterprise plans, beta), both the parent ID from the General page and each child ID belong on the allowed organization list (the `anthropic-allowed-org-ids` header) wherever tenant restrictions are in use.